# Worked example: clearing C2259 in a Zoom meeting listener

A developer building on the Zoom Windows SDK writes a listener class derived from the SDK interface `IMeetingServiceEvent`, and the build stops:

```
Error C2259: 'MeetingServiceEventListener': cannot instantiate abstract class
Error: pure virtual function "IMeetingServiceEvent::onUserNetworkStatusChanged" has no overrider
Error: pure virtual function "IMeetingServiceEvent::onAppSignalPanelUpdated" has no overrider
```

The build-errors guide in the Zoom plugin for Claude explains the cause: the class lacks implementations of pure virtual methods, the ones marked `= 0` in the interface. All of them have to be implemented.

To learn which methods those are, the developer follows the guide's procedure. They open `meeting_service_interface.h`, search for `class IMeetingServiceEvent`, note each method marked `= 0`, and implement every one. For SDK v6.7.2.26830, the guide gives this class:

```cpp
class MyMeetingListener : public IMeetingServiceEvent {
public:
    // Required by ALL versions
    void onMeetingStatusChanged(MeetingStatus status, int iResult) override;
    void onMeetingStatisticsWarningNotification(StatisticsWarningType type) override;
    void onMeetingParameterNotification(const MeetingParameter* param) override;
    void onSuspendParticipantsActivities() override;
    void onAICompanionActiveChangeNotice(bool isActive) override;
    void onMeetingTopicChanged(const zchar_t* sTopic) override;
    void onMeetingFullToWatchLiveStream(const zchar_t* sLiveStreamUrl) override;
    void onUserNetworkStatusChanged(MeetingComponentType type, ConnectionQuality level, 
                                   unsigned int userId, bool uplink) override;
    
    // Required when WIN32 is defined
    #if defined(WIN32)
    void onAppSignalPanelUpdated(IMeetingAppSignalHandler* pHandler) override;
    #endif
};
```

The two methods named in the error messages fall into different groups. `onUserNetworkStatusChanged` is the last of eight methods that the guide marks as required by all versions. `onAppSignalPanelUpdated` is required when `WIN32` is defined, so the example encloses it in `#if defined(WIN32)` and `#endif`.